A travel-booking assistant has several hundred functions for flights, hotels and rail, and Claude finds the right one on demand. The first response names `search_flights`, and the developer now has to send the flight results back without breaking the thread.

This is the follow-up step of the Claude API's tool search tool, a server-side tool that searches a catalog of tools marked `defer_loading: true` and loads only the matches. The next request has three parts:

1. The assistant's content, passed back unchanged, including its `server_tool_use` block (the search call) and its `tool_search_tool_result` block (the search results).
2. A user message holding the `tool_result` for the discovered tool, here `search_flights`.
3. The same `tools` array as before: the search tool plus every deferred definition.

Deferred definitions stay in the request because the API needs them to run searches and to expand references to discovered tools.